A deputy general counsel took the short setup during a busy week. Things have calmed down, and she wants to fill in the details she skipped. A colleague who did the same needs to fix just one part of his answers.

Both needs are covered by flags on the setup skill of the litigation-legal plugin, from Anthropic's claude-for-legal repository. To do the whole interview, at any time:

```
/litigation-legal:cold-start-interview --full
```

To redo a single part:

```
/litigation-legal:cold-start-interview --redo <section>
```

These commands matter after quick setup because that path asks only about role, practice setting, integrations and the path branch, and marks everything else `[DEFAULT]`. The deputy general counsel runs the first command for the roughly 15-minute full interview. Her colleague runs the second, naming the part he wants to revisit.